**One credential script for many servers**

Gareth maintains internal tooling and has five nearly identical scripts, each producing login headers for a different service that his team uses from Claude Code. Every fix has to be copied five times.

One script is enough. A `headersHelper` is a command that generates headers for a Model Context Protocol (MCP) server, and Claude Code sets these environment variables when running it:

| Variable | Value |
| :- | :- |
| `CLAUDE_CODE_MCP_SERVER_NAME` | the MCP server's name |
| `CLAUDE_CODE_MCP_SERVER_URL` | the MCP server's URL |
| `CLAUDE_PLUGIN_ROOT` | the plugin's root directory, set only when a plugin provides the server |

Gareth points all five servers at the same script and passes the name to his own `get-token` command:

```bash
echo "{\"Authorization\": \"Bearer $(get-token "$CLAUDE_CODE_MCP_SERVER_NAME")\"}"
```

His servers don't come from a plugin, so `CLAUDE_PLUGIN_ROOT` isn't set for them.